While testing a product-description generator, Omar can see timing and token counts for each Claude call in his traces, but not what was asked or answered. He has been pasting print statements around every call.

The Anthropic Python SDK's OpenTelemetry tracing (beta) can record that text on its spans, the per-request trace records. The default mode, `metadata_only`, leaves it out, so he switches one client to content mode:

```python
content_client = anthropic.Anthropic(
    open_telemetry={"traces": {"content_mode": "content"}}
)
```

Setting the environment variable `ANTHROPIC_OPEN_TELEMETRY_TRACES_CONTENT_MODE=content` does the same for every client. Spans then gain `gen_ai.system_instructions`, `gen_ai.input.messages` and `gen_ai.output.messages`.

Prompts and responses often hold user data, and once exported they live under his backend's retention policy, not Anthropic's. Production should stay on `metadata_only` unless his data-handling policy covers exporting prompts.